**Design note: a weekly digest of artifact housekeeping**

This digest summarizes how an organization's Claude artifacts were rearranged, using the Compliance API activity feed at `GET /v1/compliance/activities`. It has two parts, split by whether an event can bear on who opens an artifact.

*Part one: presentation.* Two activity types go here because neither changes who can open the artifact. The first, `claude_artifact_listing_lock_updated`, appears when an organization admin locks an artifact as unlisted or lifts that lock. While locked, the artifact cannot be listed again by its owner. The digest prints `action` as received and handles all three values: `locked`, `unlocked` and `unspecified`. The second, `claude_artifact_organization_pin_updated`, appears when a pin is added or removed. A pinned artifact is what members see first among the organization's shared artifacts.

*Part two: moves.* Each `claude_artifact_moved` activity gets a line. The line says "owner" when `moved_by_owner` is true and "someone else" when it is false.

The line also shows `member_gained_count` and `member_lost_count`, and the wording around them is deliberate. The gained count covers people with whom the artifact's folder, or a folder containing it, was individually shared after the move when none was before. The lost count is the reverse. The digest therefore labels them "individual folder shares gained" and "individual folder shares lost", not "access gained" and "access lost".

Two limits justify the labels. People reached only through a group or through organization-wide sharing are never counted, which means a move with two zeros may still have given or removed access. In addition, a person counted as lost may be able to reach the artifact by another route. Moves with zero counts stay in the digest for the first reason.